No errors are budgeted for two kinds of output from a Claude customer support chatbot. General facts about the company and its products should match what Claude was given in context every time. Generated content, such as an insurance quote, should appear at the right moment and be relevant and accurate, since a quote is vital information for a successful customer interaction. Both goals are set at 100 percent, under the names response accuracy and content generation effectiveness respectively.